The mobile team behind an expense tracker for freelancers wants Claude to suggest a category for each receipt. Their phone app is built with React Native, and their test suite runs in Jest with a simulated browser page, the `"jsdom"` environment. They plan to drop the Claude calls straight into both.

Neither place will work with the Anthropic TypeScript SDK (`@anthropic-ai/sdk`), the library for calling the Claude API from TypeScript or JavaScript. React Native is not supported at this time, and Jest's `"jsdom"` environment is not supported either.

The categorizing code belongs on a runtime that the SDK does support, such as a Node.js 20 LTS server that the phone app talks to. The tests for that code can stay in Jest, provided the version is 28 or greater and those tests run with the `"node"` environment.